Feature availability on Claude Platform on AWS is typically same-day with the Claude API, and beta features pass through with `anthropic-beta` headers. Some feature limitations apply to both points. Amazon Bedrock works differently: `bedrock-mantle` and `bedrock-runtime` both follow the Amazon Bedrock release schedule and offer the beta features that Bedrock supports. On `bedrock-mantle` those are requested with the `anthropic-beta` header, and on `bedrock-runtime` with the `anthropic_beta` field of the InvokeModel request body.